Protecting sensitive data and customer information against cyber threats that keep growing more sophisticated is one reason Anthropic gives for modernizing legacy code. Modern systems, in its view, offer better protection because they build in up-to-date security practices and technologies, and because active vendors and open source communities update them regularly. Anthropic makes this argument under the heading "Risk reduction" in its Code Modernization Playbook.